**Worked example: measuring user profile coverage with a Claude usage report**

A team attributes Claude API traffic to end customers through user profiles, sending each customer's `uprof_` ID with requests. Their own logs list an ID on every end-customer request, but such logs show what was sent, and API responses never repeat the ID. A gateway could be discarding the header unnoticed. The team wants to see what Anthropic received.

The usage endpoint of the Usage and Cost Analytics API provides that view. The API is in beta, and this measurement is available on the Claude API and on Claude Models on Google Cloud (Anthropic managed).

**The query.** The team chooses a short, recent range of one day, leaves out `time_bucket_width`, and sets these parameters:

```text
group_by[]=user_profile_id
limit=1000
```

**The report.** Each user profile with usage gets a row. An additional row has `user_profile_id` equal to `null` and collects the usage that named no profile. The team reads every page before calculating.

**The comparison.** Suppose `requests` sums to 50,000 over all rows and the `null` row holds 2,000. Then 4% of the day's requests named no user profile.

**The follow-up.** To locate any leak, they test each code path twice, once with the malformed ID `not-a-profile` and once with a real ID. A path that returns `400` and then succeeds is delivering the ID. A path that accepts the malformed value is not. For individual Claude API calls they also use the Claude Console's Logs page, which shows a carried ID as **User profile** for Messages API requests of the last 30 days, excluding batch, Claude Code, Claude Agent SDK and Claude Managed Agents requests.